**Q: If I copy a user's `configLibrary` folder to their new laptop, will the API key they saved in Claude Desktop come along and work?**

Not from the files alone, if the key is encrypted. Claude Desktop on third-party (3P) stores an API key saved in the in-app configuration window in the `configLibrary/` files and, in version 4.4212.0 or later, encrypts it with the operating system's secure storage where the app can use it. An encrypted key can be decrypted only through the secure storage of the OS user account that saved it, so a bare copy of `configLibrary/` can't be decrypted elsewhere.

The exception is when that account's secure storage moves with the user. For example, in a Windows roaming profile that carries the user's DPAPI keys, the saved key also decrypts on the other device.